# What a `503` leaves unknown about a Claude Tag Bundle

A `503` from the Claude Tag API (beta, Claude Enterprise organizations only) leaves two questions open: whether the change was stored, and whether the failure will pass. For the repositories and plugins of a Claude Tag Bundle, a client has to consider both before resending.

## Was anything stored?

On the repository list, the cause is that GitHub failed or refused Claude's requests, or that Anthropic couldn't complete a check. Some of the change, or all of it, might already be in place. On the plugin list, Anthropic couldn't read the list or complete a check, and the change might have been stored.

The next step for either list is to read it again. A retry follows only if the change is still needed, and it uses exponential backoff. When the failed request added many plugins, several smaller requests replace it. Each request replaces the whole list, so each one sends the current list plus a few more plugins.

## Will it pass?

Some causes last, so the number of retries needs a limit. Once the retries have all failed, two checks remain:

1. **Data location.** An organization that stores data outside the US receives `503` every time it adds a repository or plugin, or adds or updates a credential or domain entry. The Anthropic account team can confirm whether this applies.
2. **A block at GitHub.** For repository requests, a GitHub organization in the Bundle might block Claude's GitHub App, for example through an IP allowlist.

If neither explains the failure, contact support.

Those same additions and updates fail differently when the organization isn't enabled to run Claude's sessions in the cloud. The response is then `403` with `remote_sessions_not_enabled`, which is also a question for the account team.